**I'm building an admin panel for our agents' memory stores. Which store-level operations should it cover?**

There are six. A memory store in Claude Managed Agents (beta), the container that carries information across an agent's sessions, supports `create`, `retrieve`, `update`, `list`, `archive` and `delete`. Two deserve a confirmation dialog: `archive` makes a store read-only with no way back, and `delete` permanently removes the store with all of its memories and versions.

If your panel sets beta headers explicitly, memory store calls use `agent-memory-2026-07-22` on the Claude API, Claude Platform on AWS and Claude Models on Google Cloud (Anthropic managed). Adding `managed-agents-2026-04-01` to the same call returns a 400 error. Amazon Bedrock uses `managed-agents-2026-04-01` instead.